**Q: I do everything in Claude Code. Anthropic's Marketing plugin is only for the desktop app, so I can't use it, right?**

You can use it. The Marketing plugin, published in Anthropic's GitHub repository anthropics/knowledge-work-plugins, is primarily designed for Cowork, which is Anthropic's agentic desktop application, but it also works in Claude Code. Cowork is the main target and not the only place it runs.

The plugin covers five areas of marketing work: content creation, campaign planning, brand voice management, competitive analysis and performance reporting. It bundles slash commands, skills and connectors for that job function.